**Q: I keep rebuilding the whole `/claude-api hillclimb` report just to see whether my trace files are malformed. Is there some kind of lint mode?**

There is, provided you have the full viewer. Pass `--check` to `build-report.mjs` along with the flow:

```
build-report.mjs <flow> --check
```

It flags the common trace-format mistakes without rendering the report. Traces are the recorded turns of each eval case, kept in `traces/`. Run the script with `node` or `bun`; it lives in `shared/evals/report/` under the claude-api skill's base directory. The lite builder, `build-report-lite.mjs`, doesn't offer this option. With lite, open a linked trace file and verify by hand that it is a JSON list of `{role, content}` turns.